The `openTelemetry` array accepted by the Anthropic PHP SDK's `Client` constructor has keys at two depths. At the top sits `tracerProvider`, which selects the specific OpenTelemetry tracer provider that the client uses. Beside it is `traces`, a nested array, and `contentMode` lives inside that nested array. Setting `contentMode` to `'content'` records content.

```php
use Anthropic\Client;

$client = new Client(
    openTelemetry: [
        'tracerProvider' => $tracerProvider,
        'traces' => ['contentMode' => 'content'],
    ],
);
```